**`medium` as the first effort level to try after a budget**

`medium` is the default effort level on Claude Opus 5.6 and the place to begin when a `budget_tokens` thinking budget has to be replaced. The old number shouldn't be converted into a level. Run your own tasks at several of the five levels, `low`, `medium`, `high`, `xhigh` and `max`, and pick from the results. In a Python Messages API call, the starting point looks like this:

```python
thinking={"type": "adaptive"},
output_config={"effort": "medium"},  # or "max", "xhigh", "high", "low"
```